Billable code execution is one of three things that Linked billing (Claude Platform OAuth, beta) can't charge to a customer; Message Batches and Claude Managed Agents are the other two. After you move a customer off their own Claude API key, you pay for any of these that you run for them. A stricter rule covers an organization that Anthropic has limited to billing customers: it can't use these three features at all.